**`browser_state`: present on success, absent on error**

`browser_state` is a block that the SDK builds from your driver's state report and appends to each successful result of the browser toolset, which is in beta for Python and TypeScript. For four members it is the whole result: after `new_tab`, `switch_tab`, `list_tabs` or `close_tab`, Claude reads the block and nothing else. A result marked as an error has no `browser_state` block at all.